**Get Federation Issuer and Update Federation Issuer**

Get Federation Issuer and Update Federation Issuer, both part of the Claude platform's beta organization API, act on a single issuer named by `{federation_issuer_id}` in the path. Get is a **GET** request, and Update is a **POST** request to the identical path.

```
GET  /v1/organizations/federation_issuers/{federation_issuer_id}   (Get)
POST /v1/organizations/federation_issuers/{federation_issuer_id}   (Update)
```

Each needs an OAuth access token with the `org:admin` scope. Admin API keys are not accepted for either one.